After Claude writes a page, the person may ask to keep it, publish it or pass it to others. The Folder plugin in the Claude Marketplace has a skill for those requests. The page goes to Folder as an artifact and can be shared from there. Notes that people leave on the artifact can be read, and changes are made by issuing a new version. These steps belong to the skill named `folder-artifacts`.